Sofia runs unattended overnight Claude Code jobs for a data team and has them set to keep trying when requests fail. One morning she found a job still waiting, hours after her organization had hit its spending cap. She wants such a job to stop at once so that she sees the failure.

Claude Code 2.1.239 addressed this case. Persistent retry mode, identified by `CLAUDE_CODE_RETRY_WATCHDOG`, was changed to fail immediately on two kinds of error: organization spend-limit errors and out-of-credits errors. Before that version, it waited indefinitely for a reset.

On 2.1.239, Sofia can leave persistent retry mode on. If her organization reaches its spend limit or runs out of credits, the job fails right away instead of sitting idle until a reset.